Marcus, an organization owner at a state budget office, gave the Analysts directory group access to a forecasting service. Most analysts see its tools in Claude Desktop, but Lena does not. He checks the directory and finds that she is in Analysts, and also in a group called Supervisors.

This is expected behavior in Claude for Government. Marcus added a connector, which links Claude to a service's Model Context Protocol (MCP) server, at the group level. A connector added for a directory group does not always reach every member of that group. Only one group's settings apply to each person, and connectors are part of those settings. If the Supervisors settings are the ones that apply to Lena, the Analysts connector does not reach her. A connector added while editing the organization's settings has everyone in the organization as its audience instead.